`organization_mcp_servers_disabled`, `organization_media_urls_disabled` and `schema_compilation_rate_limit_exceeded` are API error codes that the Anthropic TypeScript SDK added in version 1.23.0, released on 2026-12-18. A fourth code, `mcp_server_name_invalid`, is older by two releases: it was added in version 1.21.0, which came out on 2026-12-14. MCP in these names stands for Model Context Protocol.